An aquarium shop's owner hired a freelancer to add Claude-written care sheets to the shop's Rust inventory program. The freelancer followed a forum post and got it working, then noticed that `Cargo.lock` lists `anthropic` at a 0.0.x version and wonders whether this is Anthropic's own code.

It isn't. The `anthropic` crate name covers two different projects. Releases numbered 0.0.x are a community crate, and their interface differs from the official one. Anthropic's official Rust SDK for the Claude API begins at version 0.1.0, so that number is the dividing line to check.

The freelancer should move to 0.1.0 or later and rewrite the calls for the official interface. One caution applies afterward: the official Rust SDK is in beta, and a minor release, such as the step from 0.1 to 0.2, can change its interface and require edits to the care-sheet code.